"Building Long-Running Agents for Finance with Rogo and Claude" is a webinar available on demand. In it, Anthropic and Rogo take up two questions: what makes long-running, event-based agents possible, and how Rogo brings such agents into real financial workflows. The featured speakers are Nathan Wu, from Applied AI at Anthropic, and Strib Walker, Head of Product at Rogo.